**From approval to connected: signing up while adding a connector**

First the person reviews an approval page from Claude that names the developer's OAuth app and shows which details it requests. Next come the developer's own sign-up steps, with the privacy policy and terms among them. Last is the developer's permission screen, on which the person grants Claude access to their account in the developer's application. Once those three pages are done, the person lands in Claude again and the MCP connector is connected. This is the path a new user follows after selecting **Continue with Claude**, part of the beta Claude sign-in option for connectors.